The Claude chat interface is where a conversation with Claude begins: the user types a prompt, meaning the question or request for Claude, and clicks the submit button. The interface also offers two ways to see additional options and commands. One is to click the "+" button in the lower left, and the other is to type "/".